**Q: How many settings files does Claude Code read, and what's a "scope"?**

Four files, each tied to a scope. A scope is the set of people and projects that a setting saved there applies to: only you, everyone in a project, or everyone in your organization.

| Scope | File |
| :- | :- |
| User | `~/.claude/settings.json` |
| Shared project | `.claude/settings.json` |
| Project local | `.claude/settings.local.json` |
| Managed | `managed-settings.json` and other managed sources |

In these paths, `~/.claude` is the `.claude` folder in your home directory, while a bare `.claude` is the one inside your project. Besides the files, an organization can deliver managed settings to Claude Code from the claude.ai console.